Reusing a monthly chargeback request for a new month means editing two dates, not one. For November 2026, a Claude Enterprise organization's range runs from `2026-11-01T00:00:00Z` to `2026-12-01T00:00:00Z`, and the rows are split by claude.ai project and by cost code, stored as a project tag. In the Python SDK, those choices become these arguments to `client.beta.organization.analytics.cost.list`, the call for this beta Usage and Cost Analytics API report:

```python
starting_at="2026-11-01T00:00:00Z",
ending_at="2026-12-01T00:00:00Z",
group_by=["claude_project_id", "tags.claude_project[cost_code]"],
```

The dates go in `starting_at` and `ending_at`, and the two groupings go in `group_by`.